**Q:** I want a $40 ceiling on an overnight job that fans out into workflow runs. What value do I use, and can I attach it after things get going?

**A:** Set it up front. A Claude Managed Agents (beta) session budget caps the session's spend, dynamic workflow runs included, and you set it when you create the session. You can't add one to an existing session.

The amount is in cents, so $40 is a `max_list_cost.amount` of `"4000"`. Misreading the unit puts you off by a factor of 100: `"25000"` is $250.00, not $25,000, and `"500"` is $5. When the session reaches the budget, its runs pause, and the runs it paused resume when you raise or remove it.